**My compaction error handler reads `error.details.error_code` and sometimes finds nothing there. Also, is `compaction_unavailable` my fault?**

`compaction_unavailable` isn't caused by your request. In on-demand compaction (Claude API beta, `compact-2026-09-04`), it arrives as the `error.details.error_code` of a 529 `overloaded_error`. It marks a transient server problem, either while producing a summary block or while reading one that you sent back, and the fix is to retry the request.

The missing code is normal for some 400 errors. Only some of them carry an `error.details.error_code` starting with `compaction_`, such as `compaction_block_misplaced`. Parameter errors, like sending a field that can't be combined with `compaction`, come with the message alone. Treat the code as optional and log the message, because most 400 messages say what to remove or resend.